Claude Haiku 4.5 does not share a computer use beta header with Claude Opus 4.7, Opus 4.6, Sonnet 4.6, or Opus 4.5, which all take `computer-use-2025-11-24`. Desktop control on Haiku 4.5 is in beta and runs on the older `computer_20250124` version of the computer use tool. An application that switches one of those four models for Haiku 4.5 therefore changes both the tool version and the header, sending `computer-use-2025-01-24` with each Messages API request.